**Champion Kit: which permission modes to use**

The Champion Kit README says to run the plugin in Manual mode (`default`) or accept-edits mode. In those two modes, Claude Code asks before `repo-scout`, the plugin's file-reading agent, or any other tool reads a file outside the working directories, such as `~/.ssh`. Auto mode and bypass-permissions mode can skip that prompt, and the README says not to use them with this plugin.